**Q: My `verify_token` is already `async def`, so I can just call PyJWT's key lookup directly inside it without holding anything up, right?**

Declaring the method async doesn't help here, because PyJWT's `PyJWKClient` blocks while it fetches keys. In a Model Context Protocol (MCP) server built on the Python SDK, that call should stay off the event loop. Hand it to a thread with `asyncio.to_thread`, inside the `verify_token` method of your `TokenVerifier` subclass:

```python
signing_key = await asyncio.to_thread(
    self.jwks_client.get_signing_key_from_jwt, token
)
```

Here `self.jwks_client` is the `jwt.PyJWKClient` created in the verifier's constructor from the authorization server's `jwks_uri`, and `token` is the access token string being checked. You pass the method itself and then its argument. The resulting `signing_key` goes on to `jwt.decode`.